Owen keeps three git worktrees of one repository, one per feature branch. Yesterday's Claude Code conversation took place in a different worktree from the one open in his terminal today. He remembers the old routine: pick the session, get a `cd` command printed back, paste it, and try again.

Claude Code 2.1.94, released April 7, 2026, shortened this. The `--resume` flag was improved to resume sessions from other worktrees of the same repository directly, instead of printing a `cd` command. From the worktree he is in, Owen runs:

```bash
claude --resume
```

Resuming yesterday's session then happens without the manual directory change. The improvement was described for other worktrees of the same repository, which is Owen's case, since all three checkouts belong to one repo. He needs version 2.1.94 or later.